# Incident review exercise: failed edits after an upgrade from Claude Opus 4.1 to Claude Opus 5.6

This is a fictional review for practice. A team's Python editing agent moved to `claude-opus-5-6` on the Messages API. The dashboard tracked only 400 errors and showed none, yet many edits failed and input token counts climbed.

**Finding 1: exact matching broke.** The agent's replace tool compared a string parameter with file contents character by character. On Claude Opus 5.6, string parameters in tool calls keep their leading and trailing newlines, a change from Claude Opus 4.1. Any tool that matches strings exactly needed a check, and this one never got it.

**Finding 2: paths were read with string slicing.** Claude Opus 5.6 might escape forward slashes or Unicode characters differently than Claude Opus 4.1 and 4.5 do. A standard JSON parser decodes both spellings to one value:

```python
import json

escaped = json.loads(r'{"path": "docs\/caf\u00e9.md"}')
plain = json.loads('{"path": "docs/café.md"}')
assert escaped == plain
```

The fix was to read each tool call's `input` through a parser.

**Finding 3: old reasoning was counted.** Thinking blocks hold the model's reasoning. Claude Opus 4.1 strips the blocks from earlier turns, while Claude Opus 5.6 keeps them in context and counts them as input tokens. The team's forecast had assumed stripping.

**Root cause.** The team treated successful requests as proof of unchanged behavior. Several Claude Opus 5.6 changes produce no error at all, among them tokenization, image limits, compaction, context editing warnings, the timing of thinking summaries and responses with no text.